**Q: I have a Claude Code permission rule on `git push`. Will `/ship` respect it? Does it matter whether it's deny or ask?**

It matters a lot. With a deny rule such as `Bash(git push *)`, `/ship` leaves its commit and push steps to you, and no watch starts. A watch is Claude's ongoing work on the pull request after `/ship`'s review or `/steward`.

A rule that asks on `Bash(git push *)` or `Bash(git *)` behaves differently in the two phases. `/ship` can still make its own commit and push without showing that prompt. During the watch, the rule applies, including in auto mode, and when it prompts you, the watch waits for your answer.